Privacy impact assessments (PIAs) are one of the tasks for which Anthropic's legal team uses Claude. Anthropic says that writing PIAs from scratch was tedious, even when assessments followed similar patterns. The team now uses MCP servers to connect Claude to a Google Drive folder of prior PIAs. That connection is paired with a Skill that captures the company's format and the issues to look for in each new assessment.